To get a usable starting set of test items without supplying any files, ask Claude to invent them in a chat that already knows your work. Request five items, each with a short made-up input written out in full as text and a statement of what a passing answer looks like. Tell Claude explicitly that describing the input is not enough and that it must not depend on a file from you. This is the first step of building a personal benchmark in Claude Academy's beta course "AI Fluency for Scientists."